**Reviewing a pull request that logs Claude API responses. The author lists a single block type for Claude's reasoning. Is the list complete?**

It is one short. Thinking is the reasoning Claude does before answering, and a Claude API response can carry it in the ordinary thinking block or in a second type, the redacted thinking block. The logger should recognize both.

Ask the author to check any code that streams responses or sends blocks back to the API too, because both block types can stream and both can be sent back. For cost logging, don't measure visible text. Read `usage.output_tokens`, the billed number that includes the full thinking, and `usage.output_tokens_details.thinking_tokens`, the part of that total that went to thinking.